A cricket site streams Claude's ball-by-ball commentary from a TypeScript back end. When the stream reports an error partway through, the handlers for `RateLimitError` (429) and `OverloadedError` (529) are both skipped. A failure that the Claude API sends inside a running stream is an error event, and its HTTP status is either the stream's 200 or missing. No status class and no error-code class matches it in any SDK. In TypeScript, catch `APIError`, a property of `Anthropic`, and branch on the error's `type`, which carries the `error.type` value.

The accessor's name varies by language: `type` in Python, TypeScript, and Ruby, `Type` in C#, `Type()` in Go, `type()` in Java, `getType()` in PHP, and `error_type()` in Rust.